A customer-managed encryption key (CMEK) leaves a record of its use by Anthropic. Every operation Anthropic performs with the key is written to the audit logs of the organization's own cloud provider, where the key was provisioned in AWS KMS, Google Cloud KMS, or Azure Key Vault. CMEK encrypts certain Claude data, such as chats, projects, and files, and is optional for eligible organizations on Enterprise plans and the Claude Platform.